**What a scheduled task outside a project can remember**

A scheduled Cowork task that belongs to no project could draw on what Cowork already remembers, but it added nothing new to that memory. This held only while memory was turned on. Claude Desktop brought memory to these tasks in third-party deployments with v4.23118.0, released on 2026-11-05.